Before its workflow begins, the `custom-connector` skill in Claude for Manufacturing finds the plant setup. It runs this command from the task's own folder and never uses `cd` to move into the plugin:

```
python3 -I <this skill's folder>/../../shared/scripts/plant_setup.py find
```

The skill then carries out the `setup_page_first` step from that command, reads the profile located at `profile_path`, and reads any rate located at `rates_path`, following `../../shared/replies.md`.